Validate Plugin Marketplace Archive, a Plugins API endpoint for Claude Enterprise organizations, answers with a report covering three things: whether `marketplace.json` is well-formed, which plugins a synchronization into claude.ai would skip and why, and which plugins have warnings. If the uploaded `.zip` cannot be read as a marketplace at all, the endpoint does not refuse the request. It still returns a report, and that report has `valid: false`.